**The `limit` query parameter of List Environments**

`limit` is an optional number in the query string of `GET /v1/environments`, the Claude API's beta List Environments method. It sets the maximum number of environments that the response returns. When it is not sent, the value is 20. The smallest accepted value is 1 and the largest is 1000.

```bash
curl "https://api.anthropic.com/v1/environments?limit=100" \
    -H 'anthropic-version: 2026-10-21' \
    -H 'anthropic-beta: managed-agents-2026-04-01' \
    -H "Authorization: Bearer $ANTHROPIC_API_KEY"
```